A developer who repairs one cause of a prompt cache miss on the Claude API may find a different reason reported afterward. For example, an edited history entry can stay unreported while a timestamp in the system prompt is producing `system_changed`. The order of work is to resolve whatever is shown and then compare again. This follows from how cache diagnostics fills `cache_miss_reason`: it names just the first place where the two requests differ.